The Anthropic account team handles requests for access to self-hosted Claude Managed Agents. A company that wants this product starts by contacting that team. Access may already exist, though: a person who belongs to a Claude Console organization that already has it can sign in to the Claude Console at platform.claude.com and switch to that organization.